Getting an answer from Claude Opus 5.6 onto the screen in PHP has a send step and a print step. With the Anthropic PHP SDK, the send step is `$client->messages->create`, and the print step walks the returned content blocks and echoes the text ones. This version ends after the first text block:

```php
$message = $client->messages->create(
    model: 'claude-opus-5-6',
    maxTokens: 16000,
    messages: [['role' => 'user', 'content' => 'What is the capital of France?']],
);

foreach ($message->content as $block) {
    if ($block->type === 'text') {
        echo $block->text;
        break;
    }
}
```

Without the `break;`, every text block is printed.